**Pager went off at 3 a.m. for "Claude API error" and I couldn't tell whether we'd hit our rate limit or the service was overloaded. How can our Ruby code distinguish them so the alert says which?**

Rescue `Anthropic::Errors::APIStatusError` and read its `.type` field, which the Anthropic Ruby SDK exposes for programmatic error classification. It returns Symbols, among them `:rate_limit_error` and `:overloaded_error`:

```ruby
begin
  client.messages.create(
    model: :"claude-opus-5-6",
    max_tokens: 16000,
    messages: [{ role: "user", content: "Ping" }]
  )
rescue Anthropic::Errors::APIStatusError => e
  case e.type
  when :rate_limit_error then warn "Claude API: rate limited"
  when :overloaded_error then warn "Claude API: overloaded"
  else warn "Claude API: #{e.type}"
  end
end
```

Compare with Symbols, not strings, and keep an `else` branch, since those two are not the only types.